At a remote-first company, the list of jurisdictions with employees keeps growing, and nobody necessarily tells the legal team. That is the reasoning Anthropic's employment-legal plugin (claude-for-legal repository) gives for one of its setup questions. Its cold-start-interview skill, which maps the states and countries where an employer has people, has Claude ask whether the company is remote-first or office-based when the user has not provided a jurisdiction list.